Before shipping a web app with Zoom's ready-made video interface, a team can confirm that SDK credentials are in environment variables, that HTTPS is on for production and that session JWTs are generated only on the server. It can check that unmounting the component calls `uitoolkit.destroy()`, that network issues are handled and that a loading state shows while the JWT is fetched. Browser testing covers Chrome, Firefox, Safari and Edge, plus mobile responsiveness when mobile is a target. These checks form the Zoom plugin's production checklist for the Zoom Video SDK UI Toolkit.